# What to store while a resumable turn is open

An application that resumes Claude API turns itself under Resumable Messages (beta, header `resumption-2026-10-08`) needs a small record per open turn. The table lists its contents.

| Item | Reason to keep it |
|---|---|
| Resumption token | On a message thread, holding the token is your job. |
| Complete blocks | The thread stores them too, but its server storage expires long before the token. |
| Earlier turns, `system`, `tools`, beta headers | Resuming with the full conversation needs all of them. |
| Latest container ID | Once a response of the turn has returned a `container` object, every resuming request sends it. |

**Tool calls.** Complete `tool_use` blocks for client tools count among the complete blocks and are sent back during a pause with no `tool_result`. A turn may also pause inside a call; never parse or run that incomplete call. Server tools need less care. A `pause_turn` response carries `stop_details.resumption`, has no incomplete block, and on resuming with its token the API runs the server tool calls that have no result yet, other than skipped calls.

**Empty turns on a thread.** When a turn finishes without a complete block and is left unresumed, your copy of the conversation still keeps its `assistant` message, with empty `content`.

**Recovery on a thread.** The record is put to use when a continue request returns an `error_code` starting with `thread_`. The thread error table governs the response. Resuming in a new thread, or without `thread`, then means sending `system`, `tools`, the earlier turns, the complete blocks, the same token and the same beta headers. The restriction on fields that can change holds in the new thread as well.